**Q: What actually goes inside `modelPricing` in Claude Code? We get a flat 15% off and I'd rather not type in every model's price.**

You don't have to. `modelPricing`, the managed setting that makes Claude Code report spend at your organization's rates instead of list price, takes two fields: `multiplier` and `overrides`. For a flat discount, `multiplier` alone is enough:

```json
{
  "modelPricing": {
    "multiplier": 0.85
  }
}
```

The number must be greater than 0 and at most 10. It scales every cost Claude Code computes, whether or not an `overrides` row (per-model rates) covers that cost. Values below 1 are discounts and values above 1 are markups. The key needs Claude Code v2.1.242 or later, markups need v2.1.271 or later, and user, project, and local settings can't set it.